**How to prepare an MCP server evaluation before calling any tools**

An MCP server evaluation is a set of questions that tests whether an LLM can get correct answers from the server's tools alone. The evaluation guide in the mcp-builder skill (anthropics/skills repository) builds one in five steps: Documentation Inspection, Tool Inspection, Developing Understanding, Read-Only Content Inspection and Task Generation. The last step produces 10 human-readable questions that an LLM should be able to answer with the server. The first three steps are preparation, and they go as follows.

1. **Read the target API's documentation.** Learn which endpoints exist and what functionality they offer. Where something is ambiguous, fetch additional information from the web. Parallelize this work as much as possible, and make sure that each subagent only examines documentation, whether from the file system or from the web.

2. **List the server's tools.** Inspect the MCP server directly and study the input/output schemas, docstrings and descriptions. Do not call the tools at this stage.

3. **Repeat the first two steps.** Iterate several times until you have a good understanding. While refining that understanding, think about the kinds of tasks you want to create. The guide asks for tasks that are reasonable and realistic but very challenging.

One restriction holds through these steps and the two that follow. In the guide's words, "At NO stage should you READ the code of the MCP server implementation itself". Your knowledge of the server at this point comes from the API documentation and from the tools' schemas, docstrings and descriptions.

Once preparation is done, step 4 begins using the tools, and step 5 turns what was found into the questions.